Before committing to a cloud provider, the founder of a landscaping-estimate tool wants to be sure one interface detail survives the choice: a short line telling contractors what Claude is figuring out while they wait for a quote.

The detail is thinking titles, and it is offered broadly. Through the Messages API it is in beta on the Claude API, Amazon Bedrock, Claude Platform on AWS, Microsoft Foundry, and both forms of Claude Models on Google Cloud (Anthropic managed and Google managed). On each of those six, every model that the feature supports can be used. Amazon Bedrock's `bedrock-runtime` endpoint is a separate case with its own model list, and Claude 4.6 and earlier models there might reject the header with a 400 error. Wherever the tool runs, it streams the request, sets `thinking.display` to `"titles"`, and sends the `thinking-display-titles-2026-12-01` beta.